**Server-side or in my own code: who should shrink a long Claude conversation?** *We run Claude Opus 5.5 on the Claude API and want its earlier thinking to stay valid.*

Leave it to the platform. On preserved-thinking models such as Claude Opus 5.5, each `thinking` block's `signature` is checked against the conversation as you sent it, so the API's own threshold compaction and context editing never count as edits. The check honours Claude Platform's server-side compaction and context-editing shapes, including on-demand compaction, which is in beta as `compact-2026-09-04`.

Client-side compaction rewrites earlier turns. Depending on your setting, that loses the reasoning after the edit point (`drop_block`) or fails the request (`error`). Without the `compact-2026-09-04` beta, keep-tail and background compaction have no natural append-only form.